A parking-payments startup wants a one-line kill switch for its receipt-sorting agent, and the developer planned to call an SDK method. None exists: for self-hosted Claude Managed Agents, neither the SDK nor the `ant` CLI can pause an agent. The pause is a plain HTTP `POST` to the team's own server, with the agent's ID in the path and the server API key in `x-api-key`:

```bash
curl "$ANTHROPIC_BASE_URL/v1/agents/agent_local_011CYm1BLqPXpQRk5khsSXrs/pause" \
  -sS \
  --fail-with-body \
  -X POST \
  -H "x-api-key: $ANTHROPIC_API_KEY" \
  -H "anthropic-version: 2026-10-21" \
  -H "anthropic-beta: managed-agents-2026-04-01"
```

`ANTHROPIC_BASE_URL` must point at that server. The request is destructive in one respect. It ends the sandboxes of the agent's sessions, including idle ones, and files outside a `/workspace` volume don't come back when the agent is unpaused.